A graduate student's Claude Code mod adjusts the result of each request to the model. In her test she fires one request, tries to read the answer straight away, and finds that she holds a stream and not the final object.

Under `claude plugin test`, the `turn.step` event streams, so the test reads it to its end. `$` is the test's stand-in for Claude Code, and she has already registered a stub, an async generator that answers `turn.step` in Claude Code's place and returns an object whose `answer` is `'ok'`. The TypeScript test continues:

```typescript
const stream = $.turn.step({ turnId: 't', index: 0, model: 'claude-test', messageCount: 1 })
let step = await stream.next()
while (step.done !== true) step = await stream.next()
const result = step.value
```

When the loop ends, `result` is the object the stub returned, after her mod's `turn.step` hook has had the chance to change it. If the hook leaves it alone, `result.answer` is `'ok'`.